"Anyone at [your organization]" is an option under General access in the share dialog on Claude Team and Enterprise plans. Choosing it lets any signed-in member who has the link view the chat. It depends on the admin setting Share chats with everyone in your organization, which is on by default. When an admin turns that setting off, members can share only with specific people and groups. Chats already shared with everyone then open only for the people and groups they were shared with, until the setting is turned back on.